**Pull request description: system prompt update for the release-notes agent on Claude Fable 5.2**

**Why.** Moving to Claude Fable 5.2 calls for a review of prompts and harnesses written for earlier models. In Anthropic's testing, some older instructions added cost, caused side effects, or had no effect anymore.

**Removed first: an old style rule.**

```text
one instruction per sentence, in 20 words or fewer
```

Claude Fable 5.2 adheres closely to style rules, and a hard limit of this kind can make its writing choppy. Unneeded rules come out before the new reporting text goes in.

**Added: Anthropic's `# Communicating clearly` block.** Its first words are "Write for an intelligent but low-context reader." It tells the model that the reader has seen none of its reasoning, tool calls, or opened files and may be arriving from other work. On structure, it asks for key points up front and progressive disclosure, so that no early line leans on a reference defined much later. It also asks the model to skip unnecessary details unless the reader wants them, without losing essential context. The block is meant to be adapted, so this change appends a length instruction for our product managers.

**Expected effect.** Anthropic's testing of the block showed less dense final reports and fewer semicolons on agentic tasks, plus shorter sentences on workflow automation tasks. Early testers had rated Claude Fable 5.2's writing higher than Claude Fable 5.1's and comparable in clarity to Claude Opus 5.5's.

**Flagged, not yet changed.** Our skills and agent files contain standing instructions to delegate. Unneeded ones will be removed if testing shows Claude Fable 5.2 delegating too much.

**Rollout.** New conversations only, since a stored conversation resumed with a changed `system` can be rejected.